Quarterly planning at a ferry-and-ports group depends on a notebook that adds up Claude usage from each division by hand-copied exports. The data engineer who maintains it wants one feed covering the whole group, whose divisions are organizations under a single parent organization.

A `read:analytics` key at the parent organization level does this: it reports usage and cost across the parent organization. Two requirements come first. The key is only available with Centralized Management, and at least one organization under the parent must be on the Claude Enterprise plan. The group meets both, so the engineer asks a parent organization owner or admin to open the API keys page of admin.claude.com (https://admin.claude.com/api-keys) under **Identity and access**, click **Create key**, give the key a name, and select the `read:analytics` scope. The notebook then authenticates with that one key.